**`~/.claude/backups/` in Claude Code**

`~/.claude/backups/` became the location of Claude Code's config backup files in version 2.1.47, released on February 18, 2026. Before that release, the backups were placed in the root of the user's home directory. The stated reason for relocating them was to reduce clutter in the home directory, and the change referenced issue anthropics/claude-code#26130.